What `PairedDelta` offers over a pair of `SplitScore` intervals is statistical power. Both types belong to hillclimb state schema v2, used by the claude-api skill's eval reports. A `SplitScore` holds a score with optional confidence bounds, and setting two of them side by side is an unpaired comparison. `PairedDelta` subtracts the reference from the variant case by case, so between-case variance cancels out. As a result, the two variants' unpaired intervals can overlap even though the paired delta is clearly non-zero.